**Q: Elapsed-time counter for a Claude agent. Caching on. How do I avoid wrecking cache hits?**

Append it and never edit what came before. Prompt caching on the Claude API depends on the cached prefix, the earlier part of the conversation, still matching what you send. Updating a timer inside earlier content breaks that match.

Add the elapsed time after the newest user message, shown against any limit you have, for example "Elapsed: 40 of 120 seconds." Everything already sent stays as it was, so the prefix still matches.

Before you add any signal that the model sees, read the migration notes for your target model. Some models read harness text inside or straight after a tool result as a possible prompt injection.